**Q: Is there a knob for how hard Claude works on a reply? I assumed it topped out at "high".**

The knob is `effort`, an optional field inside the `output_config` object of a Claude Messages API request, and `high` isn't the ceiling. Five values are valid, from least to most: `low`, `medium`, `high`, `xhigh` and `max`. The setting tells the model how much effort to put into its response. The tradeoff is time: a higher level may produce a more thorough analysis, but the response takes longer to arrive.

```json
{
  "output_config": {"effort": "xhigh"}
}
```